**Revert to this version**

**Revert to this version** makes an earlier version of an uploaded plugin or skill the one that members of a Claude Team or Enterprise organization get. An Owner opens the item's **Version history** in **Organization settings**, opens the menu of the wanted version, selects **Revert to this version**, and confirms. The **Current** marker, which identifies the version members receive, then moves to it. Items synced from a repository can't be reverted.